Amazon Bedrock exposes Claude through two endpoints, and TypeScript code needs a different client for each. Consider a service whose requests go to `bedrock-mantle`: its client is `AnthropicBedrockMantle`. A second service that relies on the `InvokeModel` API at `bedrock-runtime` uses `AnthropicBedrock`. The two services differ in the class they construct but share a dependency, since Anthropic's TypeScript SDK ships the pair in a single Bedrock package:

```bash
npm install @anthropic-ai/bedrock-sdk
```